**Before and after: moving a beta Claude call out of front-end code**

A staff scheduling page, written in TypeScript, creates its Anthropic SDK client in the browser.

*Before (runs in the webpage):*

```typescript
const client = new Anthropic({
  apiKey: "...", // a key written into the page's code
  dangerouslyAllowBrowser: true
});
```

The option `dangerouslyAllowBrowser: true` enables browser support, and the page has two weaknesses as a result of running there. Any colleague who loads it can copy the key and use it for whatever that key allows; being an internal tool changes nothing. The requests can also be refused with a 401 error despite the option, since some organization and workspace settings, zero data retention (ZDR) among them, block browser requests.

*After (runs on the team's back end):*

```typescript
const client = new Anthropic({
  apiKey: process.env["ANTHROPIC_API_KEY"]
});

const response = await client.beta.messages.create({
  model: "claude-opus-5-6",
  max_tokens: 1024,
  messages: [{ role: "user", content: "Hello, Claude" }],
  betas: ["context-management-2025-06-27"]
});
```

The page now talks to the back end, and the back end talks to the Claude API. The server call enables context editing, a beta feature, with two pieces: the method lives under the client's `beta` property, where most beta API features are found, and the `betas` array holds the feature's beta header, `context-management-2025-06-27`.

One browser use remains reasonable, which is developing or debugging on your own computer. For that case, create a Developer API key limited to a single workspace without production data, and give it a short expiration when you create it.